**Organization settings > Members after JIT or SCIM provisioning**

Organization settings > Members is where a provisioned user's status can be changed by hand on a Claude Enterprise plan. Users provisioned via JIT or SCIM are given an Enterprise seat automatically when one is available, but that assignment can be altered later. Admins and above may manually adjust the member's status on this page, for example by removing their seat assignment.